During a deploy, the trace collector for a fitness-class booking assistant was unreachable for a minute, and the missing data showed up later. A week afterward, a mistyped credential caused `401` responses, and those traces never reappeared. The developer wants to know why the two outages ended differently.

The Claude API retries only some failures when it sends OpenTelemetry spans to a destination, the OTLP endpoint configured to receive them. It tries again later, a limited number of times, after any of these:

* A timeout
* A connection, TLS, or DNS failure
* An invalid address
* A `408`, `429`, or `5xx` response

Other failures aren't retried. The unreachable collector was a connection failure, so it qualified. A `401` isn't on the list. Because the retries are limited in number, a long outage can outlast them.